# Troubleshooting: a service account role update fails in the Claude API

This entry covers failed calls to Update Service Account Workspace Member, the Claude API endpoint that changes a service account's role in a workspace (`POST /v1/organizations/workspaces/{workspace_id}/service_accounts/{service_account_id}`).

**The credential is refused.** Look at what kind of credential the request carries. Admin API keys are not accepted here. The endpoint needs an OAuth access token with the `org:admin` scope, which comes either from running `ant auth login --scope org:admin` or from a workload identity federation (WIF) rule. Replace the key with such a token and send the request again.

**The response is HTTP 400.** Check whether the workspace named by `workspace_id` has been archived. A request against an archived workspace returns 400.

**The workspace is fine, yet the update is rejected.** Check the other ID in the path. When the service account itself is archived, it cannot be updated, and the endpoint rejects the attempt to change its workspace role. The workspace and the service account are separate things to verify, and either one being archived stops the update.

**The response is HTTP 403.** Open the response body and read `error.details.error_code`. The endpoint can return a 403 in which that field has the value `sandbox_egress_restricted`. Logging this nested field, and not only the status number, shows whether that specific error occurred.

**Some other status appears.** The endpoint can also return the Claude API's general HTTP errors, as any method can, so a failure need not match one of the cases above.